`wait` as the name of a custom tool conflicts with async tools on the Claude Messages API. The feature's own wait tool, which Claude Opus 4.8 and newer models call to pause for slow results, always has that name along with the type `wait_20261101`:

```json
{ "type": "wait_20261101", "name": "wait" }
```

A custom tool called `wait` doesn't count as this tool, and `tools` can't contain both. Give the custom one a different name, such as `pause_playback` for a tool that pauses media.